"Find the failed payment, trace it to the invoice, then trace the invoice to the contract." That sequence is the daily job of a billing-dispute investigator built on the Claude API, and no step can start until the previous one finishes. Its developer wonders whether a lead model with cheaper helpers would cut costs.

A lead model that delegates to lower-cost workers is the orchestrator strategy, and this job is a poor match for it. When work is one dependent chain, or fits in a single context without a long cost tail, the orchestrator's model running alone at lower effort came out ahead in every case that Anthropic measured on earlier models. Those cases were the harder BrowseComp set and DeepWideSearch, and independent external work reports the same pattern.

The developer should keep one model, lower its effort setting (for example from `high` to `medium`), and compare score and cost on real disputes.